The last day to cancel a cleaning contract falls on a Saturday, and a facilities coordinator at a private school assumes that gives her until Monday. She asks the legal team to confirm.

Under the business-day check in the renewal-tracker skill, the date moves the other way. The skill, part of the commercial-legal plugin in Anthropic's claude-for-legal GitHub repository, rolls a cancel-by date on a Saturday back to Friday, and a date on a Sunday back to Friday as well. A date on a holiday in the contract's governing-law jurisdiction rolls back to the prior business day.

The rule is to roll back, never forward, because rolling forward means the notice arrives after the window closes. By default her deadline is therefore Friday, although a contract's own definition of "business day" controls if it has one.